**Why sandboxed Bash commands started asking for permission**

If Bash commands that Claude Code runs in its sandbox began prompting after an update, the cause is release 2.1.325 of November 13, 2026, which put those commands under the ordinary permission flow unless told otherwise. The way back to running them unprompted is to set `sandbox.autoAllowBashIfSandboxed: true`. An organization whose managed settings enable the sandbox has to place that line in its highest-ranking managed source.